**Q: We run Claude Code on Amazon Bedrock, and I assumed the limits on cross-session messaging, such as the size cap, were a Bedrock thing. Would switching providers remove them?**

No. Cross-session messaging, where Claude passes text from one Claude Code session to another, has limits that are properties of the messaging channel itself: plain text only, a same-machine size cap, refusal of rapid bursts, loop throttling, and reply chains that can pause or be cut off. They apply wherever the feature runs.

Provider availability is a separate matter. On Bedrock, same-machine messaging requires Claude Code v2.1.248 or later, and Claude can't find cloud sessions or sessions on your other machines. Reaching those needs a session connected to Remote Control with a claude.ai sign-in. Switching can close that gap, but the channel limits stay.